**Claude Code crashes at launch on Linux. Missing libs?**

*Version prints, startup fails. How do I check dependencies?*

Run `ldd` against the Claude Code binary and filter for shared libraries it can't locate:

```bash
ldd "$(command -v claude)" | grep "not found"
```

Any lines in the output are missing libraries, and you may need to install system packages to supply them. The command finds the binary through `command -v claude`, so `claude` must already be on your PATH. If `claude --version` reports command not found, sort out PATH first.

On Alpine Linux and other distributions built on the musl C library, also look into a musl or glibc binary mismatch, which is a separate problem to check.